**Q: I'm new to this. I opened Claude inside Outlook and it says "Connect your mailbox". Isn't it already in my mailbox? What does it want from me?**

Having the add-in installed and having it connected are separate things. Claude for Outlook uses your mailbox for search, triage, and calendar, and this screen means it has not connected to that mailbox yet.

Select "Connect mailbox" and follow the steps that Microsoft shows. If Microsoft tells you that an admin must approve, select "Copy link for your admin" and send that link to your Microsoft 365 administrator. They give a one-time consent for Microsoft Graph, the service through which Claude for Outlook reads mail and calendar data.